The Autonomous Coding Agent Demo in Anthropic's claude-quickstarts repository follows a defense-in-depth security approach, found in `security.py` and `client.py`. It has three layers. An OS-level sandbox runs bash commands in an isolated environment. Filesystem restrictions confine file operations to the project directory only. A bash allowlist permits only specific commands, and the security hook blocks any command that is not on it.